**A tutorial says to generate my key on the Claude Console's API keys page. Same for Claude Platform on AWS?**

No. That page isn't available for Claude Platform on AWS. Keys are managed in the AWS Console instead, under **Claude Platform on AWS → API keys**.

Two other pages that a first-party tutorial may point to are also absent. **Members** doesn't apply, since AWS IAM is what manages access to your organization. The **Claude Code** page isn't available either, and if you want to see how much Claude Code is being used, open the **Usage** page in the Claude Console, where that usage appears.